A finance lead budgeting for Claude in Microsoft Foundry might ask how many credits to purchase up front. There are none to buy, because Foundry usage involves no prepaid credits, no balance and no commitment. The cost is billed through the Azure Marketplace and shows up on the Azure bill, stated in Claude Consumption Units (CCUs).